PgBouncer's transaction mode has to be left when you roll self-hosted Claude Managed Agents back to 0.18.0 or an earlier release and your PgBouncer version is 1.26 or later. Those releases can stall behind that combination. The change is made outside the old release's configuration files, so preparing the values files or the Compose files doesn't cover it.